To let the Claude Tag custom gateway sample in anthropics/claude-tag-wif-gateway-sample trust identity tokens from several issuers, name every one of them, separated by commas, in an environment variable called `CLAUDE_TAG_ISSUERS`. Accepting just one issuer other than the default, `https://identity.anthropic.com/agents`, needs only `CLAUDE_TAG_ISSUER`; if both variables are set, the plural one wins. Under Docker the variable is passed with `-e`:

```bash
docker run -p 8000:8000 \
  -v "$PWD/config.yaml:/app/config.yaml:ro" \
  -e EXAMPLE_API_TOKEN=... \
  -e CLAUDE_TAG_ISSUERS=... \
  claude-tag-gateway-sample
```